**`workflow_run.phase_started` and the phase ended event**

`workflow_run.phase_started` signals that the plan of a workflow run has entered a phase. A workflow run is background work started by the agent of a Managed Agents (beta) session in the Claude API. Every `workflow_run.phase_started` gets one matching phase ended event, `BetaManagedAgentsWorkflowRunPhaseEndedEvent`, which comes before the run's `workflow_run.status_ended`. It is emitted when the plan leaves the phase or when the end of the run closes it. The ended event does not say whether the phase's work was finished or why the plan left.